Nothing further happens once the Claude API refuses a request from a developer who never opted in to refusal fallbacks: the response has the stop reason `refusal`, and no other model is tried. A team that is writing fresh code for Claude Fable 5.2, whose model ID is `claude-fable-5-2`, should therefore treat opting in as the starting configuration. The server-side way of doing so is available on the beta messages call under the beta header `server-side-fallback-2026-07-01`, names `claude-opus-4-8` as the model to fall back to, and is the parameter called `fallbacks`.